A clinician clicks a citation in a drug comparison and lands on a company's front page, with no sign of the announcement being quoted.

Anthropic's asset-comps writing style guide, part of the anthropics/life-sciences GitHub repository, requires specific URLs and treats homepages as bad links. A ClinicalTrials.gov citation goes directly to the study page with its NCT number, the registry's trial ID. A PubMed citation uses the PubMed ID (PMID) format, and DOI redirects are avoided when a PubMed ID is available.

```
https://clinicaltrials.gov/study/<NCT ID>
https://pubmed.ncbi.nlm.nih.gov/<PMID>/
```

For company materials, the link points to the particular press release or presentation. The guide marks a bare company address such as `https://www.company.example` as bad because it requires navigation.